**Which streamed blocks count as finished?**

A client reading raw stream events from a resumable Claude API turn can see a block start, receive some output, and close before it is done. Such a block does not belong in the `content` that the client builds, and the event that closes it says so with `incomplete: true`. The rule comes from Resumable Messages, a beta feature whose requests are meant to be streamed the way any long request is. Developers working through an SDK can skip event handling and take the final message, whose fields match those of a non-streamed response.